A network administrator at a retail chain serves the company's plugin catalog from an internal web server. One team asks him to include a plugin that exists only as a git repository, with no zip file.

In Claude Desktop on 3P (third-party), an HTTPS-hosted plugin marketplace (a `marketplace.json` catalog served as static files) can do this, because a plugin's `source` can also point at a git repository. Three conditions come with it. Claude Desktop clones that repository without a credential, so the perimeter firewall must allow the repository's host. Devices running a version before Claude Desktop 20.12914.0 also need Git installed. And the plugin installs automatically only when its `source` has a full commit SHA in `sha`. He allows the host in the firewall, checks app versions across stores, and adds the commit SHA.